`GET /v1/compliance/activities` is the operation called "Query compliance activities" in Anthropic's Compliance API. It lists compliance activities for the authenticated tenant, meaning the tenant that the request is authenticated as. The path sits directly under the `/v1/compliance` prefix and contains no path parameter such as an organization identifier.

```http
GET /v1/compliance/activities
```